# How to leave a short task running over SSH and close your laptop

These steps prepare a Claude Desktop SSH session, in which Claude Code runs on a remote machine, for a task that needs six hours or less. They assume that you use a Claude account, with which Desktop signs Claude Code in on the remote machine.

1. **Update Claude Desktop first.** Desktop can't always reconnect to a task that was in progress when it updated, so install any update before you begin a long task.

2. **Start the session without a worktree.** Edits made in a worktree can fail during the time that Desktop is disconnected.

3. **Allow more steps to run without approval.** Every permission mode leaves Claude able to stop and ask you something. To make that happen less often, choose Auto mode or add allow rules to `~/.claude/settings.json`. Edit the file on the remote machine, because Desktop doesn't copy the one on your computer.

4. **Send your last message.** Do this while the laptop is open and Desktop is still running.

5. **Wait two minutes after Claude starts to respond.** Desktop uses this time to renew the sign-in on the remote machine.

6. **Close the laptop or quit Desktop.** Don't archive or delete the session on your way out, because doing either while Desktop is connected stops the task.

The two-minute wait covers tasks of up to six hours only. A longer task needs Desktop running and connected so that the sign-in can be renewed.